Replying to a customer who asks for a new capability means recognizing the idea without promising a delivery date. One template does this with the line "While I can't commit to a specific timeline, your feedback directly informs our roadmap priorities." Before that line it notes why the capability would be valuable and confirms that the product team has received the documented request, and afterward it offers an alternative when there is one. This is the Feature Request initial response in the ticket-triage skill of Anthropic's customer-support plugin.